**What is ASOSpy in the Claude marketplace?**

ASOSpy is a plugin that brings App Store and Google Play market intelligence to Claude. Its listing in the Claude marketplace describes two parts: a connection to the ASOSpy MCP server, which is how Claude reaches the app-market data, and six research skills that come with the plugin. It covers both of the major mobile stores, Apple's App Store and Google Play, so it is aimed at questions about the mobile app market.